**Taking over a pull request from PR Steward**

To move a pull request from PR Steward into your own Claude Code session, first stop PR Steward and then pull the branch. Until that's done, neither `/ship` nor `/steward` starts a watch, the follow-up work that Claude does on a pull request from your session. The sign that this is the obstacle is on the pull request itself: a PR Steward label, such as `claude-pr-steward-watching`.